Elena runs data tooling for a research lab and has a tool server sitting on her own machine as a script. She wants her Kotlin program to start it and exchange messages with it, and she had begun writing her own code to read and write the process's streams.

The Model Context Protocol (MCP) Kotlin SDK provides `StdioClientTransport` for this: it connects a client to a local server over stdio, the process's standard input and output. Here `command` is the launch list, such as `python3` plus the script path, and `mcp` is the SDK's `Client`:

```kotlin
val process = ProcessBuilder(command).start()

val transport = StdioClientTransport(
    input = process.inputStream.asSource().buffered(),
    output = process.outputStream.asSink().buffered(),
)

mcp.connect(transport)
```

Elena runs this inside a `suspend` function. The latest stable Kotlin SDK supports MCP protocol version 2025-11-25, so a server that accepts only 2026-07-28 will not connect.